An investment researcher wants a single assistant that remembers earlier questions, links to its sources and can look at charts. The Claude Cookbook tutorial "The one-liner research agent" configures such an agent with the Claude Agent SDK for Python:

```python
from claude_agent_sdk import ClaudeAgentOptions, ClaudeSDKClient

MODEL = "claude-opus-5-5"
RESEARCH_SYSTEM_PROMPT = """You are a research agent specialized in AI.
When providing research findings:
- Always include source URLs as citations
- Format citations as markdown links: [Source Title](URL)
- Group sources in a "Sources:" section at the end of your response"""

async with ClaudeSDKClient(
    options=ClaudeAgentOptions(
        model=MODEL,
        cwd="research_agent",
        system_prompt=RESEARCH_SYSTEM_PROMPT,
        allowed_tools=["WebSearch", "Read"],
        max_buffer_size=10 * 1024 * 1024,
        setting_sources=[],
    )
) as research_agent:
    await research_agent.query("Analyze the chart in research_agent/projects_claude.png")
    async for msg in research_agent.receive_response():
        print(msg)
```

Memory comes from `ClaudeSDKClient`, and citations come from the system prompt. `Read` handles images and documents while `WebSearch` covers the web. The 10MB buffer fits base64-encoded images. Passing `setting_sources=[]` stops the SDK (since claude-agent-sdk 0.2) from loading user and project Claude Code settings.